**A re-run that blocks in pause mode and ends after about 7 seconds**

About 7 seconds was all a re-run of the long-horizon coding agent demo lasted in one failure documented in the archived anthropics/riv2025-long-horizon-coding-agent-demo repository. Once its 5-second startup delay had passed, the outer loop of `bedrock_entrypoint.py` saw the state "pause" and invoked `release_github_issue()`, so the issue got the `agent-complete` label. Meanwhile the agent subprocess sat blocked in `_handle_pause_mode()`. Both were reacting to the same leftover from the previous session: a stale `agent_state.json` file on EFS.